The on-call lead at an online retailer is reviewing how her team handles outages. She has read that the Engineering plugin in anthropics/knowledge-work-plugins has an `/incident` command that runs a response workflow of triage, communication, mitigation and postmortem writing, and she wants to know which paging and outage tools the plugin names.

They are grouped under Incident management, written in plugin files as the placeholder `~~incident management`, meaning whichever tool of that kind the user connects. PagerDuty is the MCP server included with the Engineering plugin. Opsgenie, Incident.io and FireHydrant are listed as other options.

Her team uses Opsgenie, so she would connect an Opsgenie MCP server instead of relying on the included PagerDuty one. Any MCP server in the Incident management category works, because the plugin's workflows refer to the category rather than to a single product.